**What's the back-out plan if a model stops answering once Bedrock retention is `none`?**

In zero data retention (ZDR) setup on Amazon Bedrock, you send a test request to each Claude model that the `bedrock-mantle` allowed-modes check didn't find. If that request returns a `ValidationException` about the retention mode, set the earlier mode again and contact your Anthropic account team.

The rollback depends on knowing what the earlier mode was, so capture it before you change anything. On `bedrock-runtime`, this command shows it:

```bash
aws bedrock get-account-data-retention --region us-east-1
```

The retention step is done in each AWS region that you use, and `bedrock-runtime` and `bedrock-mantle` each have their own setting, so keep a note of the prior value wherever you make the change.